**Are `300401`, `300404` and `300411` magic numbers? They show up on OCSF events built from Compliance API attestation activities.**

They are computed. In the Security posture mapping to the Open Cybersecurity Schema Framework (OCSF) 1.6.0, `type_uid` is `class_uid * 100 + activity_id`. An `org_security_control_attestation_updated` activity has `class_uid` `3004`, and its `action` field selects the `activity_id`:

| `action` | `activity_id` | `type_uid` |
| --- | --- | --- |
| `attested` | `1` (Create) | `300401` |
| `cleared` | `4` (Delete) | `300404` |
| `lapsed` | `11` (Deactivate) | `300411` |

Taking `lapsed` as the example, 3004 × 100 + 11 = 300411. The values `changed` and `renewed` both use `3` (Update), which gives `300403`.